**Q: `jest` just hangs when Claude Code runs my tests with sandboxing on. Do I have to turn the sandbox off to run tests?**

No. With Bash sandboxing on, Claude's shell commands run in a sandbox that limits where they can write and which hosts they can reach, and `watchman` is incompatible with that sandbox. That incompatibility is why `jest` hangs or fails.

Have Claude run Jest with `watchman` turned off:

```bash
jest --no-watchman
```

The flag is the fix for both symptoms, the hang and the outright failure. If the command still reports an error, press `Ctrl+O` to read it in the transcript viewer.